A QA tester pastes an old sign-in return link into her browser, and the app she is testing happily continues as though the user had just logged in. The handler reads the code in the link and ignores everything else.

The app is a Model Context Protocol (MCP) client using the OAuth flow for HTTP-based transports. After the user logs in and consents, the authorization server redirects back to the client with a `code` and the `state`, the value the client put in its authorization request. If the authorization server supports RFC 9207, the redirect also includes `iss`, which names the issuer.

The MCP client should discard any response whose `state` is missing or different from the value it sent. If the request carried `state=af0ifjsldkj`, only a redirect returning that same value should be accepted. Her bug report can ask for exactly this comparison.